**`earlierNames: true` and the Secret that holds a Foundry key**

`earlierNames: true` in the server values file changes where a Foundry API key goes on a Kubernetes install of self-hosted Claude Managed Agents. Normally `ANTHROPIC_FOUNDRY_API_KEY` is put in the `cma-server-upstream` Secret. With that value set, the Secret has another name, which you look up among the earlier object and command names. In the Docker Compose stack, you pass `ANTHROPIC_FOUNDRY_API_KEY` to the server as a variable.